A nonprofit's bookkeeper can plainly see "annual membership fee" in a Word document, yet a search of the file's underlying XML finds nothing. Anthropic's docx skill explains why: Word splits text across many `<w:r>` elements, called runs, because of things like revision ids and spell-check markers. A phrase visible on the page often doesn't exist as one contiguous string. The skill's `merge_runs.py` script merges adjacent, identically formatted runs in `word/document.xml` without changing content or rendering. It accepts an unpacked directory or a `.docx` directly:

```bash
python scripts/merge_runs.py unpacked/
python scripts/merge_runs.py doc.docx -o merged.docx
```

Because only runs with identical formatting are joined, the document looks the same afterward while its text becomes findable.